Shopify is one of the two storefront connectors in Anthropic's Small Business plugin. The plugin's connector map says it holds orders, customers, products with images, stock levels and ShopifyQL analytics. It holds no payouts, because the connector's scopes exclude Shopify Payments; skills therefore ask the owner about settlement timing and never infer it. Each inventory read through this connector takes one `productId`.